**External Storage in the Anthropic Terraform Provider**

The Anthropic Terraform provider, installed from the source address `anthropics/anthropic` and currently in public beta, includes a resource named `anthropic_beta_external_storage`. It stands for a storage bucket that lives in an organization's own cloud account. Anthropic writes inference data into that bucket from each workspace to which the storage is attached.

Two conditions must hold before the resource is usable. The provider must run with an organization-level credential, and Anthropic must have enabled External Storage for the organization. Where the feature has not been enabled, the API answers with a 404.

The resource has a single required argument, `provider_config`, which describes the bucket. Inside it are two optional nested attributes, `aws` and `gcp`, one for each cloud. This argument cannot be updated in place. Any change to it makes Terraform replace the resource, which means destroying it and creating it again.

Creation does more than register the bucket. A create also activates the storage, and activation is the moment at which Anthropic checks the bucket. The order of work follows from this: the bucket itself, and Anthropic's access to it, have to be set up before Terraform creates the resource. When one of Anthropic's checks fails, the apply fails and displays the checks that did not pass. The next apply then replaces the storage.